**`text_editor` vs. a tool I wrote vs. `web_search` in the Claude API: three separate handlers?**

Two of them share one execution model. Claude API tools fall into three categories, and the main dividing line is where the code runs.

- User-defined tools: you write the schema, and your application runs the code.
- Anthropic-schema tools, such as `text_editor`: Anthropic publishes the schema, and your application still runs the code.
- Server-executed tools, such as `web_search`: Anthropic runs the code.

The first two are both client-executed and work identically: the response contains a `tool_use` block, you perform the operation, and you send a `tool_result` block back. Only the schema's author differs. For server-executed tools, you enable the tool in the request and never construct a `tool_result`.